Each new hire at Olivia's company follows a wiki page to connect Claude Code to the internal ticketing server, and each month someone mistypes the address. As the administrator, she wants everybody to have the connection without doing anything.

The `managedMcpServers` managed setting fits. Claude Code 2.1.259 added it on September 2, 2026, so that organizations can provide MCP servers to every user. MCP is the open standard by which Claude Code connects to such servers. Entries use the same shape as those in `.mcp.json`, so Olivia can take the ticketing server's existing `.mcp.json` entry and place it under `managedMcpServers` in managed settings.

There is one restriction to check first. The setting is for HTTP and SSE servers, and entries that name a command to run are skipped. A server that has to be launched by a command can't be distributed this way.